Billing, authentication and cost tracking differ from one Claude Code deployment option to the next, but one default stays constant. Whether an organization picks Microsoft Foundry, Google Cloud's Agent Platform, Claude Platform on AWS, Amazon Bedrock, the Anthropic Console or Claude for Teams/Enterprise, it starts with prompt caching already switched on.